**After switching to Claude Managed Agents, the agent can't see the repo on my laptop. Did I enable the wrong tools?**

The tools are right, but they now work on a different filesystem. Under the Claude Agent SDK, built-in tools ran in your process against your own disk. In Claude Managed Agents (beta), `{"type": "agent_toolset_20260401"}` turns on those same tools, and they run inside the session sandbox against `/workspace`.

```python
agent = client.beta.agents.create(
    name="Task Runner",
    model="claude-opus-5-6",
    tools=[{"type": "agent_toolset_20260401"}],
)
```

The SDK options that pointed at local paths, `cwd` and `add_dirs` (TypeScript: `additionalDirectories`), are replaced by session resources. Upload or mount the files that the agent needs as resources of the session, and the sandboxed tools can then work with them.